**Same assignment, different effect: raising the token budget in Go versus Java**

Developers who maintain Claude integrations in both languages often assume that changing `max_tokens` mid-loop means one thing. In the beta tool runner, the SDK helper that manages the tool-use loop and its history, it means two.

In Java the change doubles as a retry. The pattern tests `BetaStopReason.MAX_TOKENS.equals(message.stopReason().orElse(null))`, doubles `runner.params().maxTokens()` without passing a ceiling such as 8192, and calls `runner.setNextParams(runner.params().toBuilder().maxTokens(doubled).build())`. The truncated message is not appended, so the identical conversation prefix is resent with more room. The loop breaks when the ceiling has been reached. It converges because only the `max_tokens` branch mutates anything, while ordinary turns are appended automatically until no tool calls remain.

In Go the change only looks forward:

```go
runner := client.Beta.Messages.NewToolRunner(
	[]anthropic.BetaTool{getWeather},
	anthropic.BetaToolRunnerParams{
		BetaMessageNewParams: anthropic.BetaMessageNewParams{
			Model:     anthropic.ModelClaudeOpus5_6,
			MaxTokens: 1024,
			Messages: []anthropic.BetaMessageParam{
				anthropic.NewBetaUserMessage(anthropic.NewBetaTextBlock(
					"Should I pack an umbrella for Portland?",
				)),
			},
		},
		MaxIterations: 10,
	},
)

for {
	message, err := runner.NextMessage(ctx)
	if err != nil {
		log.Fatal(err)
	}
	if message == nil {
		break
	}
	runner.Params.MaxTokens = 2048
}
```

`Params` is a public field, and whatever is written to it between two `NextMessage(ctx)` calls shapes the next API request. It has no influence on history: the Go runner, unlike its counterparts in other SDKs, adds the assistant message and tool results every time. An assignment on every pass, as above, therefore discards nothing, and the loop ends when `NextMessage` returns a `nil` message to signal a completed conversation. For the same reason, editing `Params` does not reproduce Java's discard of a truncated turn.